**`ComplianceSettingsStateParam` (Claude API, Compliance Settings)**

`ComplianceSettingsStateParam` is a type in the Claude API's Compliance Settings, defined as a choice between two objects.

```
ComplianceSettingsStateParam = ComplianceSettingsStateEnabledParam or ComplianceSettingsStateDisabledParam
```

The first option, `ComplianceSettingsStateEnabledParam`, is an object with `type: "enabled"`. The second, `ComplianceSettingsStateDisabledParam`, is an object with `type: "disabled"`. It is a separate type from `ComplianceSettingsState`, whose two forms have names without the `Param` suffix.